**Q: When my page receives postMessage events from the embedded Zoom frame, I can go straight to switching on the message type, right?**

Not straight away: check the origin first. The Web SDK Embedding guide in the Zoom plugin for Claude, a partner-built plugin in Anthropic's knowledge-work-plugins repository, uses this listener in either the parent page or the iframe:

```javascript
window.addEventListener('message', (event) => {
  // Verify origin
  if (event.origin !== 'https://trusted-domain.com') return;
  
  const { type, ...data } = event.data;
  
  switch (type) {
    case 'MEETING_STATUS':
      handleMeetingStatus(data);
      break;
    case 'LEAVE_MEETING':
      handleLeaveMeeting();
      break;
  }
});
```

The `message` handler compares `event.origin` with a trusted domain and returns early if they differ. Only after that test does it pull `type` out of `event.data` and branch on values such as `MEETING_STATUS` or `LEAVE_MEETING`.